**Exact Bash or PowerShell ask rules under a broader deny rule**

A session's exact ask rule for Bash or PowerShell names one command that Claude Code should prompt about. Claude Code 2.1.319 (November 6, 2026) changed what happens when a broader deny rule also covers that command: the command is refused and the user is not asked. The broader deny rule decides the outcome, even though the session's ask rule matches the command exactly.